**Auto mode: server-side review of read-only and sandboxed shell commands**

Auto mode in Claude Code uses a classifier to review actions, and version 2.1.281 (September 23, 2026) widened what that review covers. Where the classifier review runs server-side, read-only shell commands and sandboxed shell commands also wait for it. If the review flags one of them, the command is blocked. The change was limited to setups with server-side review.